An engineer on a legal-forms product knows that Anthropic offers a ready-made package for PDFs, but cannot tell which field of a Messages API request should name it. His first guess was the `tools` array.

The package is an Agent Skill, a folder of instructions, scripts, and resources, and Skills go in the `skills` list of the `container` parameter. Each entry needs a `type` and a `skill_id`. An optional `version` pins the Skill to a specific version. In Python, the relevant arguments to `client.messages.create` are:

```python
container={
    "skills": [{"type": "anthropic", "skill_id": "pdf", "version": "latest"}]
},
tools=[{"type": "code_execution_20250825", "name": "code_execution"}],
```

The `tools` array still matters, because it holds the code execution tool that Skills require. A custom Skill that the team uploads uses the same entry fields, with `type` set to `custom`.